**Building a model picker here. Can my code ask the Claude API how much input and output each model allows?**

Yes, through the Models API. On March 18, 2026, Anthropic added model capability fields to both of its lookup endpoints, the one that lists models and the one that fetches a single model:

```
GET /v1/models
GET /v1/models/{model_id}
```

From that date the responses included `max_input_tokens`, `max_tokens`, and a `capabilities` object. The point of the addition was to let developers query the API to discover what each model supports. For a picker, call `GET /v1/models` to fill the list, then read those three fields for each model to show its token limits and capabilities beside its name.